Trimming cloud costs, the developer of a gardening-advice chatbot marks an encryption key for later removal, reasoning that Anthropic support could restore things if the Claude workspace turns out to need it. Anthropic can't do that.

With customer-managed encryption keys (CMEK), the key lives in the customer's key management service (KMS), and Anthropic keeps no copy. Three actions in the KMS carry the same consequence: deleting the key, scheduling it for deletion, and destroying its key material. With any of them, Anthropic can't recover the data the key protects and can't undo the action.

If the goal is to stop Claude from using the key while keeping a way back, disabling the key or removing Anthropic's access fits better. Either can be reversed, although requests that failed while the key was disabled aren't retried and retention periods keep running.